To have reference material such as report formatting rules waiting for a Claude Managed Agent on its very first session, a developer can pre-load it into a memory store. Memory stores are a public beta feature that keeps small text documents across sessions. This optional step uses `memories.create`, shown below in the Python SDK after the store itself is created. Note that `store.id` is passed positionally, ahead of every other argument.

```python
store = client.beta.memory_stores.create(
    name="User Preferences",
    description="Per-user preferences and project context.",
)
client.beta.memory_stores.memories.create(
    store.id,
    path="/formatting_standards.md",
    content="All reports use GAAP formatting. Dates are ISO-8601...",
)
```